**A teammate vanished from the list in Claude Code**

A teammate whose row disappeared after 30 seconds of all-round inactivity has not stopped: it is still running, can still be addressed, and its row returns when it takes its next turn. The hiding happens only after all listed agents have gone idle; a single working teammate or subagent keeps idle rows on screen. This is the normal behavior of the agent panel in Claude Code agent teams, an experimental feature that is disabled by default.